The on-call notes for a hotel concierge chatbot contain an unanswered question: if Anthropic ever keeps records outside the team's own encryption key, who decides, and how would the team find out?

For customer-managed encryption keys (CMEK) on Claude Platform, both parts have an answer. Preservation means Anthropic keeping specific records under Anthropic-managed encryption, which it may do in three narrow cases: legally required retention, exigent risk of serious harm, and violations of Section D.4 of the Commercial Terms of Service or equivalent terms. Outside of CSAM screening, it requires a human reviewer's explicit decision and follows Anthropic's retention policy for commercial data.

The place to look is the Compliance API Activity Feed. Every instance of preservation generates an event there, with a reason code that conveys the purpose. The notes can point on-call engineers to that feed and to the event's reason code.